**Porting a cross-organization Claude cost report between languages. What is the organization filter called in each SDK, and who may call it?**

The Usage and Cost Analytics API (beta) names the filter `organization_ids`, with these spellings:

| Client | Name |
|---|---|
| curl | `organization_ids[]` |
| Java | `organizationIds` |
| PHP | `organizationIDs` |
| C# | `OrganizationIds` |
| Go | `OrganizationIDs` |

Access is narrow. The filter and its matching `organization_id` dimension work only with a parent organization's key, meaning a `read:analytics` key created at the parent organization level to report across child organizations. Any other caller receives an error, unlike most inapplicable dimensions, which come back `null` or match nothing. If the ported report starts failing, check which credential it sends as well as the spelling.